Somebody has to answer when an agent calls a custom tool. In Claude Managed Agents, currently in beta, a session on a self-hosted sandbox can rely on either a worker or a client for that job. With both absent for a particular tool, the call gets no result and the session stays `idle`. Apart from a pending tool confirmation, which causes an identical symptom, this unserved tool is what the stop reason `requires_action` points to after a custom tool call.